The secure form that Claude offers for PINs and API keys works in two steps. First the user types the PIN or API key into the form during a browser task. After that, the browser fills the value in on the web page. Anthropic's changelog entry of Dec 18, 2026 puts it this way: "Once you've typed them in the form, the browser fills them in on the page."